A paralegal is scripting a long case summary as a Word file and wants a clickable contents list at the front. The DOCX Library Tutorial (`docx-js.md`), part of the docx skill in the resume-generator demo of anthropics/claude-agent-sdk-demos, shows how with the `docx` JavaScript library:

```javascript
new TableOfContents("Table of Contents", { hyperlink: true, headingStyleRange: "1-3" }),
```

The table of contents requires headings, and the tutorial warns that those headings must use `HeadingLevel` only. Adding a custom `style` to a heading paragraph breaks the TOC.

```javascript
// WRONG
new Paragraph({ heading: HeadingLevel.HEADING_1, style: "customHeader", children: [new TextRun("Title")] })
// CORRECT
new Paragraph({ heading: HeadingLevel.HEADING_1, children: [new TextRun("Title")] })
```

If the paralegal's contents list fails, the first thing to check is whether any heading carries a `style` property next to `heading`.